Claude Whiteboards, Claude Sheets, and Claude Data are three products that Anthropic introduced together, in an announcement titled "Introducing Claude Whiteboards, Claude Sheets, and Claude Data." Anthropic summarized what they offer in one sentence: "Now you can brainstorm on whiteboards, build sheets, and share data directly in Claude." The announcement is listed among the data and analytics resources on claude.com.